The Risk Assessment step (Step 6) of Task 1, Company Research, in Anthropic's initiating-coverage skill sets four instructions that apply to every risk Claude writes up. Claude is to describe the risk clearly, quantify its impact if possible, note its likelihood and severity, and identify mitigating factors. The skill sits in the equity-research plugin of Anthropic's financial-services repository on GitHub.